**Fixing citations that return an entire article**

If every citation in your RAG (Retrieval-Augmented Generation) app quotes a whole article, look at how the article was sent. A `search_result` block whose text sits in one block gives a supported model such as `claude-opus-5` only that block to cite, so `cited_text` returns the full text each time. Citations in the Claude Messages API identify ranges of complete blocks through `start_block_index` and `end_block_index`. To narrow them, divide the article into smaller, focused text blocks, for instance one per topic, within the result's `content` array.